To let agents on a self-hosted Claude Managed Agents server push to any branch under `agent/` plus one branch called `staging`, two entries suffice: `refs/heads/agent/` and `refs/heads/staging`. The trailing slash makes the first cover every branch under it, and the second, lacking one, covers `staging` alone. No entry can authorize a branch deletion or a change to a tag or other non-branch target, since the server always refuses those pushes. The entries belong in `git.allowed_push_refs`.